# Design note: what the summarizer sees in hand-built compaction

Hand-built compaction for a Claude agent converts the message history to plain text, has the model summarize that text, and restarts the message list with the summary alone. The first step determines what the summary can draw on, so its rules deserve attention.

`demo_compact`, the Python sample in the Claude Cookbook (published March 20, 2026), treats each kind of content as follows:

| Input | Transcript line |
|---|---|
| String content or a `text` block | `[role] text` |
| `tool_use` block (a tool call) | `[role→tool] name(input)` |
| `tool_result` block (a tool's output) | `[tool_result]` plus the first 200 characters of the body |

The tool-result branch is the only one that shortens its input:

```python
body = block.get("content", "")
body = body if isinstance(body, str) else json.dumps(body)
lines.append(f"[tool_result] {body[:200]}{'…' if len(body) > 200 else ''}")
```

A body that is not a string passes through `json.dumps` first, and an ellipsis marks a body that was cut. Conversation text and tool inputs reach the summarizer whole, while a long tool output is represented by its opening characters.

The demo that exercised this function used a synthetic conversation made only of string messages: six question-and-answer pairs on model organisms for aging research and one on their tradeoffs. It went from about 741 tokens to about 449, or 39% smaller. No tool calls were involved, so the 200-character cut played no part in that figure, which describes one short conversation and is not a general compression rate.